**Q: Two agents coordinate through Claude API calls from a `limited` sandbox, but the second one shouldn't see the first one's files or secrets. Should we adopt multiagent orchestration?**

Not in that setup. Multiagent orchestration is an optional replacement in Claude Managed Agents (beta) for sandbox calls that pass work between agents, and it fits only when both conditions hold:

1. The agents can run in the session's organization, the one that runs the session.
2. They can safely share one sandbox, its files and its vault credentials.

Your agents fail the second condition, so pick another replacement. If the first agent needs the result during its session, use a narrow custom tool that your application runs and whose input it checks. Otherwise, make the calls from your own machine, CI or servers.